**`sensitivity_labels.type` sets the shape of the object (Inference hooks)**

`sensitivity_labels.type` tells an AI security server how the Microsoft Purview label read went for an upload, and it determines which other fields exist. It is part of the file frame that Inference hooks (Claude Enterprise; file checks are in beta) sends for the upload.

| `type` | Extra field |
| --- | --- |
| `found` | `labels` |
| `unreadable` | `reason` |
| `not_checked` | `reason` |
| `not_applicable` | none |

Where `reason` is present, its value is `null` if none of the named reasons fits.